Two teams at a car-rental company, one writing a TypeScript customer portal and one a C# fleet desk tool, were told to call Claude under the company's AWS permissions and billing. A Python colleague said he only had to add an `aws` extra to his usual package, and both teams went looking for a similar switch.

Claude Platform on AWS, the Anthropic-operated route through AWS, ships as a dedicated package for each of these languages. In TypeScript:

```bash
npm install @anthropic-ai/aws-sdk
```

```typescript
import AnthropicAws from "@anthropic-ai/aws-sdk";
const client = new AnthropicAws();
```

In C#:

```bash
dotnet add package Anthropic.Aws
```

```csharp
var client = new AnthropicAwsClient();
```

With empty constructors, both programs require `AWS_REGION` and `ANTHROPIC_AWS_WORKSPACE_ID` in the environment; neither value falls back to a default. After construction the clients work like the first-party ones and take bare model IDs, for instance `claude-sonnet-5-6`.